Which port does a network team need to open before an MCP tunnel on Claude Platform can connect? The traffic in question flows outbound, from the cloudflared component to the tunnel edge, over TCP and UDP, and its port is 7844. MCP tunnels are in research preview. If a tunnel stays disconnected, look at the cloudflared logs first, then confirm that no firewall is dropping outbound traffic on 7844, since that block is a frequent cause.